**How do I test the skill in anthropics/launch-your-agent without cluttering my checkout?**

Run the test from inside `test-runs/run-NN/`. The repository's CLAUDE.md describes that location as gitignored scratch space that is safe to delete. The skill generates a `./my-agent/` folder, and working in the scratch directory keeps that folder from polluting the repo root.

Trigger the Claude Code skill, which builds an agent on Claude Managed Agents, with this command. Either the project copy or the installed copy works.

```
/launch-your-agent
```

For the close-out, run the companion skill:

```
/wrap-up
```